**Q: I've got a dozen tools to define for the Claude API and I'm tired of typing the same nested schema over and over. Any shortcut?**

A small Python helper removes the repetition. The Claude Cookbook's Cost Optimization guide uses `_tool(name, description, params)`, where `params` is a dict mapping parameter names to their descriptions:

```python
def _tool(name, description, params):
    return {
        "name": name,
        "description": description,
        "input_schema": {
            "type": "object",
            "properties": {k: {"type": "string", "description": v} for k, v in params.items()},
            "required": list(params),
        },
    }

deny = _tool(
    "deny_claim",
    "Record a DENY decision with an exclusion code.",
    {"claim_id": "Claim ID", "code": "Exclusion code"},
)
```

Know its two limits before copying it. Every parameter becomes a described string, so even the `amount` of the guide's `approve_claim` tool is typed as a string. Every parameter also lands in `required`, so the helper produces no optional arguments.